Even a deleted Anthropic organization's External Storage can block activation of your Amazon S3 bucket as customer-owned storage (Enterprise Frontier Safeguards, beta), as can a live organization's use of part of the setup or a bucket name taken in another AWS account. Where another organization used the account, you may keep it: verify that this bucket's setup file was deployed, then retry activation. A new bucket name with a dedicated key and roles is the fix if that retry fails or the account had no other organization. Tell your Anthropic account team if the new bucket fails likewise. The Admin API reports this as the `already_registered` check.